Late one afternoon, Mei-Lin tried to recall which hosts she had entered in a setting for her Claude for Government organization. She asked the admin portal's assistant to read them back, and it could tell her only that two were saved.

That is how Ask Claude, the question panel in the Claude for Government admin portal, treats such settings. For a list or free text that an administrator types into a setting, Claude is given how much is saved, such as "2 hosts", and not what is saved. Rewording the question won't reveal the entries, because this limit applies to every question.

The same goes for secrets. Claude isn't given tokens, keys, or values that the portal masks, so Ask Claude can't recite or check them. To see her host list, Mei-Lin has to look somewhere other than Ask Claude.